**Five tags sent, one `400` back, no culprit named**

Finding the bad entry means resending the five tags separately and noting which request fails. Those requests aren't dry runs. If four are accepted and one is rejected, the project now has four of the five tags until the last one is corrected and sent. The extra work is needed because `error_code` errors for project tags, a beta feature of the Claude Admin API, don't identify the tag responsible.